A clinical geneticist spends her evenings checking several separate sources for updates on her unsolved paediatric cases and cannot keep pace. Professor Daniel MacArthur said his team was working on this with Anthropic, the Murdoch Children's Research Institute and the Victorian Clinical Genetics Service, building a multi-agent approach to rare disease diagnosis. That means teams of AI agents, each specialised to search one type of information relevant to a patient's diagnosis. One might check population databases, another searches clinical registries, and another monitors the published literature. MacArthur said they were building towards agent teams that work together 24 hours a day, constantly looking at the latest information and updating human curators any time something could be relevant to a particular child's case.